**It's a security improvement, so does the thinking check give it a pass?**

*I plan to relocate stored memory from `system` into a `tool_result` for every Claude conversation, old and new, in one release.*

No exemption exists. The move is a real safety fix, but the preserved-thinking check requires the conversation before a thinking block to be unchanged. Taking a file or stored memory out of `system` or the opening message of a running conversation is an edit that invalidates all of its earlier thinking. On 2026-12-16 this was observed on the Claude API as a 400 with `prefix_mismatch_behavior` set to `"error"`.

Split the release. New conversations use the `tool_result` form from the start and never hit the problem. Running ones need a separate decision about their existing thinking.